**Forum answer: "My Claude Fable agent got expensive once a person started approving steps"**

> My agent uses Claude Fable 5.1 on the Claude API with the 5-minute prompt cache. Since I added a human approval step, which often takes six minutes or so, sessions cost far more. Is that plausible?

Yes. A wait longer than five minutes lets the cached prefix expire, and the next request pays to write it again. Anthropic measured this on a 20-issue triage job. When every turn waited 6 minutes, a Claude Fable 5.1 session on the 5-minute cache cost $22.89 USD. Switching to the 1-hour cache brought it to $3.01 USD. Claude Fable 5.2 showed the same pattern, $20.36 USD against $2.61 USD.

Occasional approvals matter too. With one turn in ten paused, Claude Fable 5.1 cost $4.50 USD on the 5-minute cache and $2.96 USD on the 1-hour cache, while Claude Fable 5.2 cost $4.16 USD and $2.82 USD. For Claude Fable 5.1 on that job, the two durations broke even at 3.1% of turns paused, so count what share of your turns wait.

Anthropic also tested a third setting, keep-alive. You stay on the 5-minute cache and, every 4 minutes measured from the previous request's start, resend the unchanged prefix with `max_tokens: 0`. It was cheapest in both cases above:

- Every turn paused: $2.62 USD on Claude Fable 5.1 and $2.50 USD on Claude Fable 5.2.
- 10% of turns paused: $2.36 USD and $2.29 USD.

If your approver sometimes disappears for much longer, note that the 1-hour cache beat keep-alive on both models with 45-minute pauses.